A developer adding a background-job assistant to a podcast editing app types `client.agents` in her Python editor and wonders where the agent and session calls live. She also needs to tell her team how mature the feature is.

Claude Managed Agents is in beta, and that includes async tools, which let a client run a slow custom tool in the background while messaging the agent. The beta header is `managed-agents-2026-04-01`. In the Python SDK the calls sit under `client.beta`: agents under `client.beta.agents`, sessions under `client.beta.sessions`.

```python
from anthropic import Anthropic

client = Anthropic()
session_id = "sesn_..."

client.beta.sessions.events.send(
    session_id,
    events=[{"type": "user.message", "content": [{"type": "text", "text": "List today's jobs."}]}],
)
```

Agent creation follows the same prefix, as `client.beta.agents.create`, and reading events uses `client.beta.sessions.events.stream`.